**One helper looks, the other runs things**

QA lead Dmitri wants two helpers in his Claude Agent SDK pipeline. The first should read code and comment on it without touching anything. The second has to execute the test suite and explain failures. His draft gives both the same tools, which is too much for one and possibly too little for the other.

Each helper is a subagent, a separate agent instance, and each gets its own `tools` list. A read-only code reviewer uses `["Read", "Grep", "Glob"]`. A test runner needs Bash access to run test commands, so it uses `["Bash", "Read", "Grep"]`. In Python, inside `ClaudeAgentOptions`:

```python
agents={
    "code-reviewer": AgentDefinition(
        description="Use for quality, security, and maintainability reviews.",
        prompt="You are a code review specialist.",
        tools=["Read", "Grep", "Glob"],
    ),
    "test-runner": AgentDefinition(
        description="Use for test execution and coverage analysis.",
        prompt="You are a test execution specialist.",
        tools=["Bash", "Read", "Grep"],
    ),
}
```